While writing the request that defines his agent, a developer of warehouse barcode-scanning software looks for a place to name the GitHub project that the agent should work on. He is looking at the wrong request.

Claude Managed Agents (beta header `managed-agents-2026-04-01`) attaches a repository when a session is created. The agent, made earlier with `POST /v1/agents`, holds the model, system prompt and tools. The session runs that agent, and its `resources` array on `POST /v1/sessions` lists what gets mounted. A repository is an entry of type `github_repository`:

```bash
curl -X POST https://api.anthropic.com/v1/sessions \
  -H "Content-Type: application/json" \
  -H "x-api-key: $ANTHROPIC_API_KEY" \
  -H "anthropic-version: 2026-10-21" \
  -H "anthropic-beta: managed-agents-2026-04-01" \
  -d '{
    "agent": { "type": "agent", "id": "agent_abc123", "version": 1 },
    "environment_id": "env_abc123",
    "async_tools": { "type": "enabled" },
    "resources": [
      {
        "type": "github_repository",
        "url": "https://github.com/owner/repo",
        "mount_path": "/workspace/repo",
        "authorization_token": "ghp_...",
        "checkout": { "type": "branch", "name": "feature-branch" }
      }
    ]
  }'
```

The `agent` value refers to an agent that must already exist.